**Budgeting for `"drop_block"`: where does the extra spend come from?**

*I need to explain to my lead what `prefix_mismatch_behavior: "drop_block"` could add to our Claude API bill for Claude Opus 5.5.*

The setting, which needs the beta `thinking-binding-controls-2026-08-01`, discards thinking blocks that fail the prefix check because earlier content changed. Two costs follow. Claude Opus 5.5 can use more output tokens to rework reasoning it can't read anymore. The prompt cache is also invalidated, beginning at the first dropped block and covering everything after it.

How often you pay depends on your code. If something changes on every turn, each turn loses the thinking from earlier ones and the increase recurs. Run evals on your own workload before depending on the setting.